**Q: Confluence v2 IDs are numeric, but I still have to put quotes around them in JSON bodies, correct?**

Correct. In Confluence Cloud v2 request bodies, fields such as `spaceId` and `parentId` must be strings, not JSON numbers. The confluence-api skill's reference in Anthropic's claude-tag-plugins repository gives this as a request that returns a `400`:

```json
{"spaceId": 123}
```

The same value written as a string has the required form:

```json
{"spaceId": "123"}
```

This matters on calls like `POST /api/v2/pages`, whose body carries both `spaceId` and `parentId`. If that request fails with a `400`, check that your code has not serialized either ID as a bare number.